**Claude said it couldn't reach a site, and there's a card under the reply. Can I fix it from the chat?**

Yes, if it's a new site that a Claude Science plugin update added and that's still waiting to be allowed. When Claude can't reach such a site and a card appears beneath its reply, select **Review** on the card and allow the sites. On Team and Enterprise plans, you need Owner access to do this.

Don't retry right away. After the sites are allowed, wait a minute, and then select **Try again**.